Pasting a flagged conversation into a help request is unnecessary in the Enterprise Frontier Safeguards beta, since you don't have to quote or provide a Transcript to get help. The Anthropic staff working on the case have a narrow view while Anthropic Human Review is off: your Transcripts are unreadable to them, and they see limited details, for example the category, any proposed action, and the identifier. That identifier, the Safety Case's ID, is the thing to quote so that Anthropic finds the right one.